**Q: During a security incident, which jobs go to AI models and which stay with people? I assume people keep the big calls.**

That assumption matches Anthropic's Zero Trust for AI agents guide, which states the rule as "automate the bookkeeping around incidents, not the decisions." Models should take notes, capture artifacts, pursue parallel investigation tracks and draft the postmortem. Humans should make three kinds of calls: the containment calls, the disclosure calls and the customer-comms calls. So a model can gather evidence, chase several lines of investigation at once and write up the incident, while a person decides what gets disclosed and what customers are told.